Priya maintains a help-center bot and knows its overall score, but she cannot tell which questions it fails on. She has been pasting answers into a spreadsheet by hand.

The Claude Cookbook guide "Retrieval augmented generation" (published July 2, 2024) automates this in Python. Retrieval augmented generation (RAG) gives Claude retrieved documents as context. At Level 2, Summary Indexing, where each chunk is embedded with its heading and summary, the guide builds a pandas DataFrame with one row per question. Each row holds retrieval precision, recall, MRR (mean reciprocal rank) and end-to-end correctness. The lists come from the guide's own `evaluate_retrieval` and `evaluate_end_to_end` helpers.

```python
df = pd.DataFrame(
    {
        "question": [item["question"] for item in eval_data],
        "retrieval_precision": precisions,
        "retrieval_recall": recalls,
        "retrieval_mrr": mrrs,
        "e2e_correct": e2e_results,
    }
)
df.to_csv("evaluation/csvs/evaluation_results_detailed_level_two.csv", index=False)
```

Priya can open that CSV, filter on `e2e_correct`, and check the retrieval scores beside each failed question.